**Code graders, model graders and human graders**

Code graders, model graders and human graders are the three main approaches to grading model outputs in prompt evaluation, as taught in Claude Academy's course on Claude with Google Cloud's Vertex AI. A code grader evaluates outputs programmatically with custom code. A model grader uses another AI model to assess quality. With human graders, people manually review and score the outputs. Model graders and human graders can also compare two versions of an output.